**I own our Team plan, and the accept rate on the Claude Code dashboard is well under what I hoped for. What can I do about it?**

Consider giving your teams additional training on effective prompting techniques. That is the recommended response when the code acceptance rate in Claude Code usage analytics comes in lower than expected. The figure is labeled "Suggestion accept rate" on the Usage tab, and it measures the percentage of Claude Code suggestions that your team accepts.

As an Owner or Primary Owner on a Team plan, you can follow the number under Analytics > Claude Code. Usage tab data refreshes daily. Keep in mind that usage metrics cover the current calendar month and reset when a new month begins.